The backend lead at a chain of bakeries is scripting the setup of an assistant that drafts weekly ingredient orders. She wants it to run on `claude-opus-5-6` and tries to pass that string directly as a field value in Go.

In Claude Managed Agents, used through the Go SDK's `client.Beta` namespace, the model is part of the agent, the persistent object that sessions refer to by ID. The `Model` field of `anthropic.BetaAgentNewParams` takes a config struct whose `ID` holds the model name. It sits next to `Name`, `MCPServers` and `Tools`:

```go
agent, err := client.Beta.Agents.New(ctx, anthropic.BetaAgentNewParams{
    Name: "Ingredient Orders",
    Model: anthropic.BetaManagedAgentsModelConfigParams{
        ID: "claude-opus-5-6",
    },
})
```

This call belongs in setup, not in the request path, so she stores `agent.ID` for later sessions. A session can override the model for that session only, using the `agent_with_overrides` form of `agent`.